**The pasted token that went stale**

A running-club app lets Claude read workout history from a remote server that uses OAuth sign-in. The developer pasted an access token into a settings file during testing, and the lookups stopped once that token expired.

The app calls the server through the MCP connector, the beta Messages API feature for remote Model Context Protocol (MCP) servers. On the Messages API, the developer's own code obtains the access token, refreshes it, and places the current value in `authorization_token`:

```json
{
  "type": "url",
  "url": "https://mcp.example.com/sse",
  "name": "workouts",
  "authorization_token": "YOUR_TOKEN"
}
```

This object goes in `mcp_servers` on every request, so the fix is a refresh step in the app ahead of the call.

Claude Managed Agents treats credentials another way. Servers are declared on the agent, and each session references a vault for credentials, so secrets stay out of the agent definition.